In Claude Code v2.1.290 or later, `claude plugin marketplace add` can download a marketplace named `acme-x-tools` and then refuse it with `Can't use the marketplace name "acme-x-tools"`. This happens while another marketplace, added from the `github` source `acme/x-tools`, is registered under some name other than `acme-x-tools`. The clash is with that marketplace's download folder, which Claude Code names `<owner>-<repo>` regardless of the `name` the marketplace declares.